Digits do not trigger a word break when a Claude tool is named after a Java class. A developer might expect `s3_upload` for a class called `S3Upload`, yet the Anthropic Java SDK generates `s3upload`, and by the same rule `Base64Encode` turns into `base64encode`. An uppercase letter directly after a digit receives no underscore in the SDK's tool name conversion. Getting the underscored spelling requires setting the name explicitly with `@JsonTypeName`, whose value the SDK takes as written:

```java
@JsonTypeName("s3_upload")
static class S3Upload {
    public String location;
}
```